Deciding where a signature image goes on a PDF depends on whether the document has a signature field. When one exists, its coordinates settle the position. When none exists, Claude is instructed to ask the user for both the page and the location on that page, with the bottom-right of page 3 offered as a sample answer. This rule comes from the "Locate the target" step of `/pdf-viewer:sign`, a command in Anthropic's PDF Viewer plugin.